`POST /v1/agents/{id}` updates an existing agent in Claude Managed Agents (beta) and is the way to change its behavior, in place of creating another agent. An update that changes the agent bumps its version. Running sessions keep the version they pinned. New sessions get the latest version unless they pin one with `{type: "agent", id, version}`. Agents managed with the CLI command `ant apply` are the exception: their files are edited and the command is re-run.